Amara keeps a log of every shell command that her Claude Agent SDK application attempts. Since she started delegating reviews and research to subagents, the entries are mixed together and she cannot tell which agent issued which command.

The information is already available to her programmatic hook, a callback passed to `query()` that also fires inside subagents. The hook input, which is the callback's first argument, carries `agent_id` and `agent_type` fields that identify which agent fired the hook. In the Python SDK, that first argument is the `input_data` dict:

```python
from claude_agent_sdk import ClaudeAgentOptions, HookMatcher

async def log_bash(input_data, tool_use_id, context):
    command = input_data.get("tool_input", {}).get("command", "")
    print(input_data.get("agent_id"), input_data.get("agent_type"), command)
    return {}

options = ClaudeAgentOptions(
    hooks={"PreToolUse": [HookMatcher(matcher="Bash", hooks=[log_bash])]},
)
```

Returning an empty dict makes no decision, so normal permissions still apply to the command.